**Removing a cap from scheduled runs and restoring it later**

A team lifts the spending cap on its scheduled agent job for a while and later wants it back. In the Claude Managed Agents beta (`managed-agents-2026-04-01`), a deployment permits that, and it also permits a first cap on a job that never had one. An individual session differs: its cap can be changed or removed, never added. The setting is the deployment's `budget`, and each fired session gets a copy.

```json
"budget": {
  "type": "limit",
  "max_list_cost": { "amount": "500", "currency": "USD" }
}
```

Here `"500"` is cents, or $5.